**Q: New to this. Some tools in my Claude Code session have names beginning with `mcp__claude_ai_`. Where do those come from, and how should I read the name?**

Those tools come from claude.ai connectors that Claude Code fetches itself. Their names follow the form `mcp__claude_ai_<server>__<tool>`: the `mcp__claude_ai_` prefix, then the server name, a double underscore, and the tool name.

The name matters for permission rules, because a Claude Code rule matches a single MCP tool by its full name. Be aware of one exception: if your organization has set a connector tool to `ask` and that setting reaches your session, allow rules for that tool don't take effect, and Claude Code prompts on each call, or denies the call in `dontAsk` mode or a `-p` run with nothing to answer the prompt.